**Side by side: the paragraphs shared by the Haiku and Opus advisor blocks**

Anthropic offers two optional system prompt blocks for the advisor tool (beta, Messages API tool type `advisor_20260301`), which lets an executor model consult a stronger advisor model. One is a full replacement prompt for Haiku executors such as Claude Haiku 4.5 on coding work. The other is a short checkpoint for Opus executors, given for the Opus family rather than for one version. They have two instructions in common.

| Situation | Haiku coding block | Opus checkpoint |
| --- | --- | --- |
| Design, architecture or risk question, no file touched, no other tool calls | Call the advisor first | Call the advisor first |
| Simple factual lookup or arithmetic | No exemption written | Answer directly |
| First `write_file`, `edit_file` or state-changing bash call | Advisor call required in the same or an earlier turn | Same |
| `ls`, `cat`, `grep`, `find` | Not state-changing | Same |

The third row is the Hard rule. It works as a checkpoint regardless of difficulty, so one-line edits are covered. The Opus exemption in the second row reads:

```text
(This does not apply to simple factual lookups or arithmetic; those you answer directly.)
```

The Opus checkpoint is a remedy, not a default. Opus executors typically reach a suitable call rate unprompted, so the block belongs in a prompt only once you have watched Opus bypass the advisor where a consult would have helped.

Anthropic's testing explains the caution. A close variant, which lacked the read-only carve-out added after measurement, improved pass rates by roughly 7 to 10 percentage points on under-calling tasks. It also produced excess calls on tasks whose opening action needs no planning, leaving a mixed workload roughly flat overall.